**Briefing: supplier ranking as code in the StockPilot workshop**

**Location and status.** Anthropic's GitHub repository anthropics/cwc-workshops holds a SKILL.md file for the `supplier-selection` skill under `agent-decomposition/.claude/skills/supplier-selection/`. It is part of StockPilot, Workshop W5 at Code with Claude 2026. As workshop material, it is neither maintained nor open to contributions.

**Approach.** The skill treats supplier ranking as a calculation, not a matter of judgment. Its instruction reads: "Compute it in Python via code execution — do not reason about it in prose." Claude is expected to write and run one short script, rather than making a tool call for each supplier or weighing quotes by describing them in words.

**Data.** Two CSV files feed the script. Filtering `/mnt/user/data/supplier_catalog.csv` to one SKU (a product identifier) yields each candidate's `supplier_id`, `unit_price` and `min_order_qty`. A join on `supplier_id` with `/mnt/user/data/suppliers.csv` then adds `lead_time_days` and `reliability`.

**Starting code.** The skill shows this example shape:

```python
import csv
sku = "SKU-0057"
catalog = [r for r in csv.DictReader(open("/mnt/user/data/supplier_catalog.csv")) if r["sku"] == sku]
suppliers = {r["supplier_id"]: r for r in csv.DictReader(open("/mnt/user/data/suppliers.csv"))}
# join, normalize, score, sort — print the winner as JSON
```

Both files are read with Python's `csv.DictReader`. The variable `catalog` becomes a list of the rows matching the SKU, and `suppliers` becomes a dictionary keyed by `supplier_id`. The example stops there, and its closing comment names what remains to be written: the join, normalization, scoring, sorting and a printout of the winning supplier as JSON.